A pipeline that forwards an agent's output to its next step only after a clean finish can forward a refused turn by mistake. The risk arises in Claude Managed Agents (beta on Claude Platform on AWS and the Claude API), where a turn stopped by a safety classifier doesn't always report `"refusal"` as its stop reason on the `session.status_idle` event. The pipeline has to look at `stop_details.type` before it moves on, since refused turns can also arrive with `stop_reason.type` set to `"end_turn"`.